**Beyond wallets and contracts, what else does Claude get from the Etherscan connector? I'm mostly after event logs and current gas.**

Both are covered, plus two other lookups. Using `get_logs`, Claude can query event logs by address and topics over a block range. For gas, `get_gas_oracle` reads live gas-oracle prices. If you know a time but not a block, `get_block_by_timestamp` resolves a block from a timestamp, which could help you choose a block range for a log query. Finally, `get_supported_chains` lists all the chains that the Etherscan connector supports, so you can check whether a particular network is among its 60+ EVM chains.